**Q: MCP Tasks extension: which new methods?**

Three, according to SEP-2663, the Model Context Protocol (MCP) Tasks Extension proposal created on 2026-04-27:

- `tasks/get`
- `tasks/update`
- `tasks/cancel`

They work with tasks, which a server can hand back from a `tools/call` request as an asynchronous handle instead of a final result. The polling lifecycle is consolidated into `tasks/get` and `tasks/update`, while `tasks/cancel` covers cancellation. The blocking `tasks/result` method from the experimental `2025-11-25` tasks feature is not among them, because the proposal removes it. SEP-2663 is Final and does not track later protocol changes, so the current MCP specification and its changelog decide the authoritative method list.